**Symptom log: a video-production agent on the Claude Messages API**

The agent drafts scripts, calls a storyboard tool and submits render jobs.

**Everything halts while a render runs.** The render tool is slow and the agent waits for it. With async tools, the application answers the call right away and sends the result once the render finishes, so Claude continues working in between.

**Claude replies in prose when a storyboard call is mandatory.** Apply forced tool use, which requires a tool call, or a call to one specific tool, in place of a direct answer.

**The storyboard preview receives JSON that nothing has checked.** Fine-grained tool streaming forwards tool input as Claude writes it, without server-side buffering or checking of the JSON first. The client has to allow for that.

**After a model change, the preview jumps in big steps.** Check whether the tool is strict, meaning that its inputs follow its JSON Schema. On models later than Claude 5.5, strict tool input may arrive in larger parts or all at once.

**A long script stopped partway.** Resumable Messages picks a long response up from where it stopped, using a resumption token.

**Editors see a blank panel.** Two features supply text to display. Thinking titles are short status lines streamed while Claude thinks. Progress updates are short notes written between tool calls and returned as text, while the reasoning remains hidden.

**Claude should weigh each render result before its next step.** Interleaved thinking has Claude think between tool calls, about each result, before acting.